Nothing appears on the kitchen calendar. A catering startup described its `create_calendar_event` function to Claude, sent a tasting request, and left the script waiting for the booking to show up.

With a tool defined in a Claude API request's `tools` array, the definition only describes the function. Running it is the job of the developer's own code, for example by calling the caterer's calendar API. A response with `stop_reason` equal to `tool_use` means Claude has asked for the call and is waiting for the result. In Python, with `add_to_kitchen_calendar` as the startup's own function:

```python
tool_use = next(block for block in response.content if block.type == "tool_use")
result = add_to_kitchen_calendar(tool_use.input)
```

For an early test, a hardcoded value such as `{"event_id": "evt_123", "status": "created"}` can stand in. Either way, the app then returns the result in a `tool_result` block in a second request.